**How does a Google Cloud connection in Claude Tag get its name?**

The name comes from what you entered in the **Connect a Google Cloud identity** dialog. When you fill in **Service account to act as (optional)**, for example with `claude@my-project.iam.gserviceaccount.com`, the connection is named after that service account.

When there is no service account, the connection is named after the workload identity provider's ID, which is the last part of the provider's resource name. Take this provider:

```text
//iam.googleapis.com/projects/123456789/locations/global/workloadIdentityPools/claude/providers/agents
```

Its ID is `agents`, so a connection without a service account is named after `agents`. The name is shown under **Role** in the **Cloud roles** table on the **Federated agent access** page.